Claude Enterprise doesn't behave identically once customer-managed encryption keys (CMEK) are in use: certain features turn off and others change. Knowing which features are affected is one of the prerequisites for setting up CMEK with AWS KMS on Claude Enterprise, so an Owner or Primary Owner should find that out before the setup work begins.